**Why a second Claude request can skip work that the first one did**

Suppose an application sends Claude a long prompt ending in "Please summarize this" and soon afterwards sends a request that begins with the same content. On the first call Claude has nothing stored, so it does the processing and saves the result. On the second call it retrieves that saved result rather than repeating the processing. This pattern of one request writing and later requests reading is how prompt caching operates in Claude, provided that the request carries a cache breakpoint and the cached content is unchanged.